**Fetching the rest of a directory listing**

A list of organizations or users from the Claude Compliance API may stop short of the full result and end like this:

```json
{
  "has_more": true,
  "next_page": "page_8aW5kZXgicG9zaXRpb25fdG9rZW5fOTE0"
}
```

The `before_id`/`after_id` cursors used by the Activity Feed are not how these directory endpoints continue. The following request sets its `page` query parameter to the returned string, with no edits. That string is the `next_page` token, and the step repeats whenever `has_more` is `true`.